**Q: I teach fourth grade and a colleague mentioned that Anthropic has some AI training for school teachers. What is it called, and how long is it?**

The course your colleague likely means is "AI Fluency for pK–12 Educators", which is offered on Claude Academy. It consists of 10 lessons in total. Inside the course, each lesson page shows its position in that sequence. The lesson titled "Explore!", for example, is labeled "Lesson 4 of 10", with "The 4D Framework" before it and "AI capabilities and limitations" after it. When you look for it on Claude Academy, use the full title, "AI Fluency for pK–12 Educators", so that you land on the 10-lesson course named for pK–12 teachers.